An office manager wants Claude to go through her Gmail and collect RSVPs for the company retreat. So far she has been pasting messages into the chat by hand, because she hasn't given Claude any access to her inbox.

Claude's Gmail integration provides that access, and the setup has two parts:

1. In the connectors directory, enable the Gmail integration.
2. Make sure that it is toggled on in the chat bar.

The second step is the one to check before she sends her request. With both in place, Claude can search through her recent emails, extract details related to the upcoming retreat and organize the logistics she is tracking. She can then ask, for example, for a spreadsheet of who has confirmed and what travel arrangements each person mentioned.